Ten textured 3D models were Claude Opus's answer in one test where it had to build a 3D scene and had no text primitives available. According to Francisco Castro, VP of Engineering at Magnific, the model chose by itself to generate them and upload them to compose the scene. The connection it used also lets people working in Claude make assets without opening Magnific's app, and some creators finish entire videos that way. That connection is the MCP server through which Magnific exposed its tools.